Sorting through LinkedIn comments and @mentions, then answering with a reply or a reaction from a connected account, is work that Claude can do through the Ordinal connector in the Claude marketplace. Comment and mention monitoring for LinkedIn has to be enabled on the Ordinal workspace, since it is not available otherwise. Listed tools with names from this area are `ordinal_get_linkedin_mention`, `ordinal_list_linkedin_monitoring_posts`, `ordinal_list_linkedin_monitoring_mentions` and `ordinal_list_linkedin_monitoring_comments`.